# Change risk register: tightening the sandbox for Claude Desktop SSH sessions

This register covers a plan to set Claude Desktop's `sshHostSandboxUnavailable` to `refuse` and to edit Claude Code managed settings so that SSH Code sessions require a working sandbox.

| Risk | Condition | Action |
| - | - | - |
| The key has no effect | Earlier Claude Desktop versions run sessions as under `warn` | Update devices before setting the key |
| Other settings switch off | On Windows and Linux, a profile with the key can turn off an earlier version's other settings | Update devices first, using the configuration changelog for versions |
| The gateway fails to start | An older Claude apps gateway delivers the configuration and doesn't start with the key | Update the gateway beforehand |
| Windows hosts stop taking sessions | Claude Code reports no sandbox on Windows, so sessions don't start under `refuse`, except where sessions still run, such as a configuration asking for no sandbox | Identify users of Windows hosts |
| `"merge"` reaches beyond SSH | `parentSettingsBehavior` at `"merge"` covers every application that starts Claude Code under those settings, local Code sessions included, and lets its allow rules and sandbox allowlists apply | List what else runs under those settings |
| More sessions are blocked | The same settings have `sandbox.failIfUnavailable` at `true`, so sessions whose policy asks for a sandbox don't start on Windows or wherever it can't start | Check each affected machine |
| Bash prompts disappear | A sandbox starts that didn't run before, and a user, project, or local settings file on the host has `sandbox.autoAllowBashIfSandboxed` at `true`; outside Auto mode, sandboxed Bash commands skip prompts, even past an ask rule for all of Bash | Review those files first |